**Someone changed the email on their Claude account between logins to our app. They were verified before, so can the new address inherit that?**

No. Treat the new address as unverified. With signing in with Claude (beta), a refresh whose scopes include `email` returns an ID token with the account's current address but no `email_verified`, and that absence doesn't show whether the address is verified.

At each sign-in, store the address and whether the ID token included `email_verified`. After a refresh, compare the addresses. An unchanged address is treated as it was at sign-in. In Python:

```python
# At sign-in
stored_email = claims["email"]
stored_verified = "email_verified" in claims

# After a refresh
verified = stored_verified and refreshed_claims["email"] == stored_email
```